**The pair diff as the instrument**

The pair diff is `prefix_diff.py` run on captured traffic, comparing each pair of consecutive Claude API requests:

```text
python3 shared/preserved-thinking-migration/prefix_diff.py captures/conversation-0001.jsonl
```

In a preserved thinking migration, for models such as Claude Fable 5.2, it is the instrument for finding edits. The script's `--scan` mode is weaker: a scan with leads is only a reading list, and a scan with none is not proof of compliance, because an application can express an edit in words the patterns do not know.